Finding out which issue is being built, which session is active and how the deployment stands means looking in AWS SSM when running riv2025-long-horizon-coding-agent-demo, an archived Anthropic repository. The agent keeps its state there through reads and writes. The issue number is stored under `/claude-code/current-issue`, and the active session ID under `/claude-code/session-id`. The CDK workflow's deployment status, formatted as JSON, is at `/claude-code/infra/deploy-state`.